**Two admin keys in the list at once: did I do it wrong?**

**Q:** First time rotating anything, so bear with me! I made a fresh Admin API key for our Claude cost-reporting job, and now the old one and the new one both exist. Was I supposed to clear out the old one before starting?

**A:** No, you're doing it in the right order. An Admin API key, which lets a program manage or report on your organization, is replaced by creating the new key while the old key still exists. Your next move is to switch the reporting job over to the new key and check that its calls succeed. Only after that check do you delete the old key. This order holds for Console Admin API keys and Enterprise Admin API keys alike.